**Giving an internal load balancer a name that clients can reach over HTTPS**

Claude Code clients that connect over HTTPS need a hostname and a certificate that matches it. On AWS, the usual approach in this setup is a record in a Route 53 private hosted zone, aimed at the load balancer, paired with an ACM certificate for the same name, whether issued by AWS Private CA or imported. This pairing is the TLS prerequisite of the Claude apps gateway AWS example deployment, and the hostname also appears in the redirect URI `https://<gateway-host>/oauth/callback`.